**Worked example: judging meeting automation in the MCP project**

Meetings appear among the first priorities of the Infrastructure Working Group of the Model Context Protocol (MCP) project. Those priorities came out of the group's founding discussion, and the others are access and account provisioning, organization invitations, planning and voting tools, and Discord notifications and MCP bridges. Two initial deliverables bear on this example. One is to automate meeting setup, calendars, agendas, and notifications. The other is to add Discord notifications and MCP bridge support for important events.

Imagine a contributor who picks up the meeting setup task. The group's success criteria shape the work in this order.

1. **Measure first.** Success means that routine requests take less time and need fewer manual steps. The group measures both quantities before and after automation, so the contributor records how long a meeting request takes today and how many steps are done by hand.
2. **Make the task visible.** Tasks, owners, dates, and progress are to be tracked on a shared GitHub Project board, which the charter says will be linked once it is created.
3. **Measure again.** After the automation is in place, the same two measurements are repeated and compared with the earlier ones.
4. **Watch real use.** A further criterion is that maintainers use shared workflows for common tasks. The group tracks adoption and failures, so a workflow that maintainers ignore does not satisfy it, and runs that fail are part of the record.